On Claude Sonnet 5.5, Claude Haiku 5.5, Claude Fable 5.2, Claude Opus 5.5 and other models with preserved thinking, earlier turns should not be edited by your application. Changing one, a tool result for example, invalidates the thinking blocks that already follow it, and the Claude API can respond with a 400 error. That rules out a technique Anthropic tested on an earlier model: agent code that, at task boundaries, swapped any search result longer than 2,000 characters for a single-line extract. That technique is the client-side prune.